A bakery owner has just created a bot in Telegram and received a reply with a number, a colon and a jumble of letters. She isn't sure whether to copy only the letters.

She needs all of it. Bot tokens from BotFather, the Telegram account that creates bots, have the form `123456789:AAH...`: a numeric prefix, a colon, then a long string. That is the format described in the `/telegram:configure` skill of the Telegram plugin in Anthropic's claude-plugins-official repository. The plugin's README says to copy the token including the leading number and colon. In a Claude Code session she passes the full value:

```
/telegram:configure 123456789:AAHfiqksKZ8...
```

The skill tells Claude to trim whitespace from the argument and save it as `TELEGRAM_BOT_TOKEN` in the plugin's `.env` file.